A procurement specialist has a vendor's assurance that its AI product is safe and asks whether the company can skip its own review to close the purchase faster. The use-case-triage skill in the ai-governance-legal plugin, from Anthropic's claude-for-legal repository, holds that vendor representations don't substitute for the company's own impact assessment. Claude is told to flag it with this message:

> "The vendor's position doesn't substitute for your own assessment — especially for anything in the elevated or high tier."

The tiers are the plugin's governance tiers, Standard, Elevated and High, set in the team's practice profile. The warning applies to any vendor claim and carries extra weight in the upper two tiers.